**I'm new to the Anthropic Terraform provider. What fields come back on each row of the effective spend limits data source?**

Each entry in the `items` list of `anthropic_beta_effective_spend_limits` has nine read-only attributes: `actor`, `amount`, `auto_raise`, `currency`, `period`, `period_to_date_spend`, `scope`, `source` and `spend_limit_id`.

Five of them are strings: `amount`, `currency`, `period`, `period_to_date_spend` and `spend_limit_id`. The remaining four, `actor`, `auto_raise`, `scope` and `source`, are nested attribute objects. For a quick comparison of limit and usage, `amount` holds the effective limit and `period_to_date_spend` holds the member's spend so far, both in the minor unit of `currency`.